**Choosing which Claude API key to revoke**

The key to be revoked is identified by its ID, written directly into the request URL between `api_keys/` and `/revoke`. An ID looks like `apikey_01BcDeFgHjKmNpQrStUvWxYz`. In the Claude API's Revoke API Key endpoint, which disables a key permanently and irreversibly, this URL segment is the string path parameter `api_key_id`, and the endpoint has no other path parameter.

```
POST /v1/organizations/api_keys/{api_key_id}/revoke
```